A property manager's maintenance-request app has no ready-made link to Claude, so she asks whether an automation service could bridge the gap. The build-connector skill in Anthropic's Small Business plugin checks Zapier at this point, after Claude native connectors and the MCP Registry have produced no match. The plugin declares the Zapier MCP in its `.mcp.json` file, so the Zapier MCP is normally present, and it is the primary path. Claude calls `ToolSearch` for `discover_zapier_actions`, which is Zapier's own app and action discovery tool, and then runs it with the exact product name. If the app is listed, Claude goes on to check for the specific trigger or action that the property manager's use case needs, since the listing alone doesn't settle the question.